Several Interest Groups (IGs) in the Model Context Protocol (MCP) community, among them the Gateways IG, the Security IG and the Authorization IG, receive structured input about requirements that are specific to enterprises. Other groups get it as well. That input originates with enterprise practitioners and reaches these groups through the MCP Enterprise Interest Group, which lists such recommendations as part of its scope.